`BetaFederationRuleWorkspace` is the object that the Claude API's Add Federation Rule Workspace endpoint (beta) returns with status 200 after enabling a workload identity federation rule for a workspace. An example response has six fields: `created_at`, `created_by_actor_id`, `federation_rule_id`, `type`, `workspace_id` and `workspace_name`, with `type` set to `"federation_rule_workspace"`.

```json
{
  "created_at": "2024-10-30T23:58:27.427722Z",
  "created_by_actor_id": "created_by_actor_id",
  "federation_rule_id": "federation_rule_id",
  "type": "federation_rule_workspace",
  "workspace_id": "workspace_id",
  "workspace_name": "workspace_name"
}
```